**Q: We're comparing the three 5.5 models, Haiku, Sonnet and Opus. I figured Opus would have the most current data. Is that right?**

All three stop at the same point. Claude Haiku 5.5, Claude Sonnet 5.5 and Claude Opus 5.5 were each trained on data up until June 2026, so Opus 5.5 has no advantage in how recent its training data is. That June 2026 date is their knowledge cutoff, the end of the period their training data covers. Whichever 5.5 model you pick, it may not be aware of anything that happened after June 2026, and it may lack accurate information on those later events. The cutoff date won't separate these three in your comparison.